During outages, Dmitri, the on-call engineer for an online grocery service, switches between fixing the fault and typing status updates into the team's chat channel. He wonders whether Claude Code has a connection suited to that chat workspace.

His team uses Slack, so the match is Slack MCP. MCP (Model Context Protocol) servers connect Claude to external tools and services, and the MCP reference of the claude-automation-recommender skill, in the claude-code-setup plugin, lists Slack MCP as best for Slack workspace integration. It recommends the server when a team uses Slack (to send notifications), for deployment notifications to alert channels, and for incident response, where the example is posting updates.

The reference also gives a detection signal: Slack webhook URLs in a codebase suggest Slack MCP. Dmitri's deploy scripts contain such URLs, so his repository fits that pattern.